How long did a security event take to reach storage? A developer at a freight brokerage cannot say, because the pipeline keeps a single timestamp per record and overwrites it on insert.

Anthropic's mapping of Compliance API Security posture activities to the Open Cybersecurity Schema Framework (OCSF 1.6.0, an open security event schema) keeps three time values. The activity's `created_at` is used twice: `metadata.original_time` gets the string unchanged, and `time` gets the RFC 3339 string converted to milliseconds since the Unix epoch, truncated to a whole number. Separately, `metadata.logged_time` records when you stored the activity (`stored_at`), also in epoch milliseconds.

```json
{
  "time": 1794495872517,
  "metadata": {
    "original_time": "2026-11-12T15:04:32.517208Z",
    "logged_time": 1794495910000
  }
}
```

In these sample values, the fraction `.517208` was cut to 517 milliseconds. Subtracting `time` from `metadata.logged_time` gives the delay the developer wanted.